The platform team behind a hotel booking chatbot keeps a folder of hand-written shell scripts for trying requests against the Claude API. Their API resources get changed by whoever is on duty, and nobody can say what the setup looked like last month.

The `ant` CLI is the tool to adopt. It is a command-line client for the Claude API, launched on April 8, 2026. It enables faster interaction with the API, which addresses the job that the shell scripts were doing. It also supports versioning of API resources in YAML files, so the team can describe resources as text and track how those files change. For engineers who already work in Claude Code, `ant` integrates with it natively. The CLI quickstart is the place to begin setting it up.